**When shrinking a Claude Code conversation is not enough**

Compacting, clearing and delegating to subagents all work by keeping a Claude Code conversation small. Some work calls for a bigger window instead, and that comes from the choice of model. A window of 1 million tokens, known as extended context, is supported by Sonnet 4.6, Opus 4.6 and later, Haiku 5.5, Sonnet 5 and later, and the Fable models. Access varies by plan, and Claude Code lets you select model variants labeled `[1m]`.